Silence can be misleading on a newly installed self-hosted Claude Managed Agents server. If an agent with the default toolset never uses the web and no error appears, check whether web tools have been set up, because they are off after installation. The failure is visible only in the explicit case: naming a web tool in an agent and leaving it on prevents the agent from being saved until the server setting is made.